**Do I have to wrap Claude calls in my own tracing spans in Ruby?**

*We already use OpenTelemetry in our Ruby service. I assumed the Anthropic gem knows nothing about tracing, so I was about to hand-write a span around each Claude API call. Is that necessary?*

Not for per-request spans. The Anthropic Ruby SDK emits a span, which is OpenTelemetry's record of one operation, for each request that it sends. The condition is that your application registers an OpenTelemetry tracer provider. With a provider registered, requests sent by the SDK, such as those from `anthropic.messages.create`, produce spans.

Getting the spans to your observability platform is a separate setup step, which Anthropic covers in the guide "Set up OpenTelemetry with the Anthropic SDK".